Someone who doesn't write code can still get project spend totals or a CSV file, provided that one of the offered periods fits: open claude.ai/admin-settings/usage/projects, the spend by project or tag page in claude.ai. Someone who wants to put a spend limit on each member needs the Spend Limits API. In both cases, the Claude Enterprise organization can skip the beta reports by project and project tag in the Usage and Cost Analytics API.